**Q: I'm new to observability. People setting up OpenTelemetry for Claude requests say "span" and "trace" as if they mean the same thing. Do they?**

They don't. A span is the individual unit: one timed step that carries a name, a kind, a status and a set of key-value attributes. A single request sent by the Claude SDK, for instance, produces one span whose kind is CLIENT.

A trace is the tree formed by all the spans that share the same trace ID. When the Claude SDK's span for a request and the Claude API's server-side spans for that request carry one trace ID, they belong to one trace. Claude's OpenTelemetry tracing was in beta as of October 13, 2026, so its span names and attributes can change between versions.